Debugging a timed-out Claude API call in Ruby starts with the underlying exception. The Anthropic Ruby SDK keeps it on the error that it raises, under `cause`. The same holds for a connection that failed without timing out, since the timeout class, `APITimeoutError`, is a subclass of `Anthropic::Errors::APIConnectionError`. To treat the two differently, rescue the subclass first:

```ruby
anthropic = Anthropic::Client.new
begin
  anthropic.messages.create(
    max_tokens: 1024,
    messages: [{role: :user, content: "Hello, Claude"}],
    model: Anthropic::Model::CLAUDE_OPUS_5_6
  )
rescue Anthropic::Errors::APITimeoutError => e
  warn "Timed out: #{e.cause.inspect}"
rescue Anthropic::Errors::APIConnectionError => e
  warn "Connection failed: #{e.cause.inspect}"
end
```